The MCP Tasks and Events Working Group leaves out general-purpose pub/sub infrastructure that goes beyond what the Model Context Protocol (MCP) requires. Also out of scope are modifications to existing notification primitives, such as `notifications/resources/updated` and `notifications/tools/list_changed`, when those modifications do not relate to proactive server-initiated delivery. The exclusion for these primitives applies only to such unrelated changes.